**`Authorization: Bearer $ANTHROPIC_COMPLIANCE_API_KEY`**

This header authenticates a call to Get effective organization settings, the endpoint of Anthropic's Compliance API that reports the settings enforced for an organization. The word `Bearer` is followed by a Compliance API key, held here in the shell variable `ANTHROPIC_COMPLIANCE_API_KEY`. The key's organization hierarchy must contain the requested organization; otherwise the endpoint answers 404.

```bash
curl https://api.anthropic.com/v1/compliance/organizations/$ORGANIZATION_ID/settings \
    -H 'anthropic-version: 2026-10-21' \
    -H "Authorization: Bearer $ANTHROPIC_COMPLIANCE_API_KEY"
```